Hannah inherited a remote Model Context Protocol (MCP) server that a small accounting team reaches through a manually configured URL. After hearing that a new way of describing servers ahead of connection was finalized, she worries that the server will stop working unless she updates it this week.

Nothing forces an update. SEP-2127 (created 2026-01-21, status Final) defines MCP Server Cards, static metadata documents that describe remote servers, as an extension that is optional and additive. A server that publishes no card continues to work normally through standard MCP connections and runtime discovery, and no changes to core protocol messages or connection flows are required.

Hannah can leave the server as it is. If she later wants clients to find it automatically, she can begin exposing a card, and clients without card support can ignore it and keep using their configured endpoints.